# Worked example: unexpected 5-minute cache writes with web fetch

A developer builds a research assistant on the Claude API. It uses web fetch, a server tool, and every `cache_control` marker in the request has a 1-hour TTL (time to live). The response `usage` nevertheless reports tokens under `cache_creation.ephemeral_5m_input_tokens`. The sequence below accounts for them.

1. The request contains at least one `cache_control` marker, so prompt caching is enabled.
2. Claude calls web fetch, and the tool returns a result within the same request.
3. Before the next iteration of the agentic loop runs, the API puts a cache breakpoint on that server tool result.
4. Later iterations read the growing prefix from cache instead of reprocessing it.

Step 3 produces the writes in question. The automatic breakpoint always has the default 5-minute TTL, whatever TTL the developer chose for their own markers. The reported tokens are expected behavior. Web search and code execution trigger the same mechanism.

As a comparison, the developer removes all `cache_control` markers and runs the request again. No automatic breakpoint is placed this time, since requests without prompt caching don't receive one.

Next, the developer considers editing the request partway through the conversation to add web search. Toggling web search invalidates the system and messages caches. On Claude models with preserved thinking, adding the web search tool this way also invalidates the thinking blocks after the edit, and sending them back can produce a 400 error. Appending a message to change tools avoids that error.